A case manager at a housing charity was given access to Claude last month and has barely opened it. She feels unsure what to type, and she cannot see how it relates to her job. Her calendar is full of client appointments, so a scheduled training session would be hard to attend.

Claude Academy has a resource meant for her situation, the "Claude for nonprofits partnership guide for all users". It is self-paced, so she can work through it between appointments at whatever speed suits her. The guide has two purposes: helping nonprofit staff build confidence with Claude, and helping them discover practical applications for their own role. She will find it in the "Start here" group of the Claude for nonprofits collection, next to "Getting started with Claude for nonprofits" and "AI Fluency for nonprofits".